# What a session loads and how to inspect it: TypeScript Claude Agent SDK

A Claude Code session draws on instruction files, tools, plugins and user input. Several SDK releases gave host applications control over these inputs.

Instruction files come first. A subagent is described by an `AgentDefinition` in the `agents` option. Version 0.3.271 added the optional `omitClaudeMd` field, with which the subagent skips CLAUDE.md files at the user, project and local levels. The field does not affect managed policy files, which still load. That release also dropped `persistent` from the `MonitorInput` tool type.

The default tool set depends on the model. Version 0.3.268 restricted the task-tracking tools (TodoWrite, TaskCreate, TaskGet, TaskUpdate and TaskList) as defaults to Claude 3.x, Opus 4.0–4.7, Sonnet 4.0–4.6 and Haiku 4.5. A session on a different model gets them when they are listed in `tools` or `allowedTools`.

Reloading plugins can invalidate the session's prompt cache. `Query.reloadPlugins({ holdOnCacheImpact: true })`, added in 0.3.268, holds such a reload. It corresponds to `hold_on_cache_impact` on the `reload_plugins` control request.

User input has two parts as of 0.3.277: the typed prompt, and `pasted_content` on `SDKUserMessage`, which holds pasted text and follows the typed prompt. The same version added the optional `builtin` field that marks a `SlashCommand` as built into Claude Code.

To see how the context is filled, a host sends the `get_context_usage` control request. Version 0.3.268 added `kind` to each category in the response, with the values used, free, buffer and deferred. These match the `context_usage` rows of the `/context` result.